Monday morning, a business development rep named Grace has to fill her week with outreach. She needs senior people in the right department at each company, a way to email them, some sign of which companies are growing, and somewhere to keep the names.

According to its Claude marketplace listing, the Sumble plugin handles each of these steps. It lets users find decision-makers by job function and seniority, so Grace can look for, say, senior people in a given function. It enriches contacts with email addresses, meaning it adds that detail to a person's record. It tracks hiring signals from job postings. And it lets users build and manage account and contact lists without leaving the Claude conversation, so Grace's search results and her saved lists stay in one place.